Capitalization needs care when PHP code reads streamed tool input from the Claude API. While Claude produces the input for a tool call, the Anthropic PHP SDK delivers it in fragments, each one inside an event whose `delta` is of type `InputJSONDelta`. The fragment sits in a property that starts with lowercase `partial` and continues with `JSON` written entirely in uppercase. Spelled out in full, the expression is `$event->delta->partialJSON`.